**What Claude Code 2.1.221 restored for Vertex AI users**

People running Claude Code through Google Vertex AI regained a capability on August 4, 2026, provided their model was from the Claude 4.5 generation or a newer one. The capability that version 2.1.221 turned back on for those models on that platform was tool search.